**Duplicate or missing Claude API spans**

Seeing the same Claude API span twice is consistent with at-least-once delivery; deduplicate on the combination of trace ID and span ID. If spans stop arriving altogether, check whether the telemetry destination was disabled, which the API does when an endpoint redirects, resolves to a private IP address, or keeps failing for 24 consecutive hours. A working destination shows Healthy roughly a minute or less after its first span. The receiving backend must accept gzip-compressed OTLP/HTTP protobuf, the format used for this beta feature.